A graduate student sends Claude two requests in one afternoon. First he asks, "What does page 5 say?" Later he asks, "Highlight the key terms and let me review." The view-pdf skill in Anthropic's pdf-viewer plugin handles them differently. It tells Claude to use the interactive PDF viewer only when the user wants interactivity, such as opening a contract, highlighting terms for review, filling out a form, signing a page or stamping a document CONFIDENTIAL. The second request fits. The first is pure ingestion, like summarizing a PDF or extracting a table, and for that the skill sends Claude to the native Read tool. Its stated reason is that the viewer's value lies in showing the user the document and collaborating on markup, not in streaming text back to Claude.